Listing a tunnel's certificates in the Claude API depends on one beta value, `mcp-tunnels-2026-06-22`, since the Tunnels API is a research preview that can change with no deprecation period. That value goes in `anthropic-beta`, a header typed as an array of `AnthropicBeta` values. A List Tunnel Certificates request can also carry two optional string headers: `anthropic-version`, set to `2026-10-21` below, and `anthropic-workspace-id`.

```bash
-H 'anthropic-version: 2026-10-21' \
-H 'anthropic-beta: mcp-tunnels-2026-06-22'
```